**Create session**, on the Claude Console's Sessions page (`platform.claude.com/sessions`), opens the dialog box where a tunneled MCP server is attached to a Claude Managed Agents agent. First select the workspace that holds the MCP tunnel (a Claude Platform research preview) in the sidebar's workspace picker. The dialog box can add MCP servers only to a new agent, so choose **Create new agent** from the **Agent** dropdown menu and fill in **Name**. Clicking **Create session** inside the dialog box at the end saves the agent and opens the session.